**Troubleshooting OCSF events built from Compliance API Security posture activities**

These entries cover events converted from Anthropic's Compliance API to the Open Cybersecurity Schema Framework (OCSF), an open schema for security events. The mapping is written for OCSF 1.6.0.

**The event has an `actor` but lists no profile.** Add `host` to `metadata.profiles`. A profile is an optional attribute set, and `host` is the one that carries `actor`.

**The actor's type is nowhere in the event.** Copy the activity's `actor.type` as is to `unmapped.actor.type`.

**An event shows no user ID, email, IP address or user agent.** Look at the actor type. Only a `user_actor` fills `actor.user.uid` (from `actor.user_id`), `actor.user.email_addr` (from `actor.email_address`), `src_endpoint.ip` (from `actor.ip_address`) and `http_request.user_agent` (from `actor.user_agent`). A `system_actor` has its own mapping, in which `actor.service` goes to `actor.app_name`.

**A validator treats `actor.app_name` as deprecated.** OCSF 1.9.0 deprecates it in favor of `actor.application`. Whenever you validate against a release other than 1.6.0, compare the mapped attributes with that release.

**The meaning of `metadata.uid` differs under 1.7.0.** In that version it identifies the OCSF event itself, and the identifier from the originating system is held in `metadata.original_event_uid`.

**Attributes are stored as `null`.** When an activity field is `null` or absent, omit the OCSF attribute altogether.

**Fields disappear during conversion.** A handler that copies only the names it knows drops the rest. Any field without an OCSF attribute, recognized or not, belongs in the `unmapped` object under its Activity Feed name.